**Q: I've been going through the Rapid7 plugin in the Claude marketplace and assumed every tool under the `mcpidrcore` prefix was about investigations. Is that right, and what are they called exactly?**

Not quite. The Rapid7 Platform MCP plugin lists four tools under the `mcpidrcore` prefix, and only three of them have investigations in their names. The fourth is named for health metrics. The full set, as the Claude marketplace listing gives it, is:

```
mcpidrcore.mcp_idr_core_get_health_metrics
mcpidrcore.mcp_idr_core_get_investigation
mcpidrcore.mcp_idr_core_list_investigation_alerts
mcpidrcore.mcp_idr_core_list_investigations
```

Two of these names use the verb `get` (health metrics and the singular `investigation`), and two use `list` (investigation alerts and the plural `investigations`).